A Go program that wants async tools enabled on a Claude Managed Agents session says so at session creation, beside the agent reference and the environment ID. The switch is written as a union with an "enabled" variant holding an empty struct, as this call to the beta API shows:

```go
session, err := client.Beta.Sessions.New(ctx, anthropic.BetaSessionNewParams{
    Agent:         anthropic.BetaSessionNewParamsAgentUnion{OfString: anthropic.String(agent.ID)},
    EnvironmentID: environment.ID,
    AsyncTools: anthropic.BetaManagedAgentsSessionAsyncToolsParamsUnion{
        OfEnabled: &anthropic.BetaManagedAgentsSessionAsyncToolsEnabledParams{},
    },
})
```

The session parameter is `AsyncTools`, and the variant that turns the feature on is `OfEnabled`.